**tres-recon-gaps skill**

tres-recon-gaps is one of the skills in the TRES Finance plugin for Claude Code, the official TRES Finance plugin for blockchain accounting workflows, ledger management and transaction analysis. The plugin is listed in the GitHub repository anthropics/claude-plugins-community. Within it, tres-recon-gaps is the skill responsible for reconciliation gap resolution. Its output is a standalone HTML dashboard whose page title reads "Reconciliation Gaps".